# Two workspace settings in `ant` that look alike

The `ant` CLI has two workspace flags, `--workspace-id` and `--google-cloud-workspace-id`. They belong to different ways of authenticating.

| | Claude Console API key | Claude Models on Google Cloud (Anthropic managed) |
|---|---|---|
| Credential | `sk-ant-api03-...` key read from `ANTHROPIC_API_KEY` | Google Application Default Credentials |
| Workspace flag | `--workspace-id` | `--google-cloud-workspace-id` |
| Workspace variable | `ANTHROPIC_WORKSPACE_ID` | `ANTHROPIC_GOOGLE_CLOUD_WORKSPACE_ID` |
| Project flag | Not part of this setup | `--google-cloud-project` |
| Project variable | Not part of this setup | `ANTHROPIC_GOOGLE_CLOUD_PROJECT` |

**On the API key side**, you get the key at https://platform.claude.com/keys/api-keys. Specifying a workspace is needed when the key is a personal or service account key scoped to the organization, and the value must be a `wrkspc_...` ID.

**On the Google Cloud side**, you set both a project ID and a workspace ID, by flags or by variables:

```bash
export ANTHROPIC_GOOGLE_CLOUD_PROJECT=<project-id>
export ANTHROPIC_GOOGLE_CLOUD_WORKSPACE_ID=<workspace-id>
ant auth status
```

**When one machine has been used for both**, leftovers matter. An API key can take precedence over the Google Cloud settings, and so can an authentication token, a configuration profile, or Anthropic's federation variables. Correct Google Cloud IDs therefore don't prove that the CLI is using them. The evidence is in the `ant auth status` output, where the `Google Cloud` row must be marked `(active)`. If you chose flags over the variables shown above, repeat `--google-cloud-project` and `--google-cloud-workspace-id` on the status command.